Rosa runs a commercial landscaping firm. After a meeting about a pending contract, she notices that the client's facilities manager attended but isn't tied to the deal in Salesforce, and she wants the record to reflect that.

In Salesforce, a person is linked to a deal through `OpportunityContactRole`, a child object of the Opportunity rather than a column on it. The `crm-autopilot` skill in Anthropic's small-business plugin checks whether email or meeting participants are on the deal with a subquery:

```sql
SELECT Id, (SELECT ContactId, Role FROM OpportunityContactRoles) FROM Opportunity WHERE Id = ...
```

When someone who was on the email or in the meeting is missing from the opportunity, the skill instructs Claude to propose adding them. Claude is told never to add the participant silently, so the facilities manager reaches Rosa as a suggestion for her to decide on.